**I have years of `curl` behind me, where encoding is always my problem. What does `ant` do with the bytes of a file that I reference with `@`?**

By default, the `ant` CLI for the Claude API handles the encoding for you. A file reference is a quoted path with a leading `@`, such as `"@./scan.pdf"`, placed in a stdin document or a structured flag value. The CLI detects the type of the file, and a binary file is base64-encoded automatically before it goes into the request.

Two prefixes override the detection when you want to choose the encoding yourself. `@file://` forces the contents to be sent as plain text, and `@data://` forces base64.